A null result from `fields["new_field"]` is what you get when the Claude API response has no field of that name. This lookup is how a program using the beta Anthropic Rust SDK reads response data outside the SDK's types: it turns the message into JSON first and then looks the field up by name. The conversion is `serde_json::to_value(&message)?`, from the `serde_json` crate, installed with `cargo add serde_json`.

```rust
let fields = serde_json::to_value(&message)?;
println!("{}", fields["new_field"]); // null if the response has no such field
```